A genealogy website keeps a spreadsheet with one row for each external capability it uses, recording the URL path it calls and the vendor's data handling status. Kwame is adding a row for a tool that answers questions about transcribed parish registers and points to the entry behind each birth date. He is unsure which path belongs in the row.

On Claude Platform, the tool relies on citations, which return the passages of a supplied document that support Claude's claims. The data handling eligibility of citations lists a single applicable endpoint: `/v1/messages`. Kwame enters that path alone.

Beside it he records the two statuses that go with the endpoint. Zero data retention is Eligible, with restrictions that apply to Covered Models, and HIPAA is Eligible. His code makes Messages API requests, each containing a `document` block whose `citations` field has `enabled` set to true.